Prototyping, iteration and analysis were the uses that engineering, operations and go-to-market teams were encouraged to experiment with when CircleCI first began its broad work with Claude. Adoption numbers soared once the company provided a single, robust platform for AI exploration, according to the executive who commented on that phase. That executive was JP Leblanc, SVP Engineering at CircleCI.